A repository has no say over whether the Claude Code sandbox denies unlisted hosts instead of prompting. That choice comes only from user settings, managed settings, or `--settings`. A single `true` among those three keeps the strict behavior active, so a `false` in another of them doesn't switch it off. These rules describe the scope of `sandbox.network.strictAllowlist`.